Sentences about "asking the senior model" are scattered through the system prompt of a macro-writing agent for a CAD package, and the number of consultations swings from none to many. Its developer wants a steady two or three per job.

Claude Platform's advisor tool (beta, header `advisor-tool-2026-03-01`, Messages API type `advisor_20260301`) pairs a fast executor model with a stronger advisor model. Anthropic suggests an executor system prompt for coding tasks that targets consistent timing and around two to three calls per task. Order matters:

1. The timing block, beginning "You have access to an `advisor` tool backed by a stronger reviewer model."
2. Directly after it, the advice-handling block, beginning "Give the advice serious weight."
3. Everything else, including any other sentence that mentions the advisor.

One exception applies. For a Haiku executor such as Claude Haiku 4.5 running predominantly coding or write-task workloads, an alternative block replaces both.